**What the Breezy MCP server connects to**

*Question:* Breezy MCP server: does Claude reach my own Breezy Hire data through it? I'm assuming yes.

*Answer:* Yes, that assumption is correct. The Breezy MCP server, offered on the Claude marketplace as the Breezy HR MCP plugin, connects Claude directly to your Breezy Hire instance. Through that link you can both view and interact with two kinds of data: position data and candidate data. The plugin's tools reflect this. For viewing, there are tools such as `get_position` and `get_candidate`. For adding records, there are tools such as `add_position` and `add_candidate`.